**Q: What's the cost spread on Claude Fable 5.2 between its cheap and expensive effort settings for repo work?**

About five to one. On Anthropic's internal agentic-coding benchmark, Claude Fable 5.2 ran alone on all 370 repository tasks, once each at `low`, `medium`, and `high` effort. At `low` it scored 88.9% for $1.05 USD per attempt. At `high`, its default on the Messages API, it scored 93.5% for $5.39 USD per attempt.

For the middle setting, a useful reference is Claude Opus 5.5: at its default effort (`medium`), it cost under two thirds as much per attempt as Claude Fable 5.2 at `medium`. That Fable 5.2 figure is a single run, with 369 of 370 tasks scored after a setup-check failure.